**Exercise: who appends the edited tool result?**

The tool runner in Anthropic's SDKs (beta) runs the tools that Claude requests. In Python and TypeScript, the loop can change a `tool_result` block before it returns to Claude, to transform the output or to add metadata such as `cache_control` for prompt caching. C# and Go give no hook for modifying that block.

Both loops below assume a runner created with `model` set to `claude-opus-5-6`, from `client.beta.messages.tool_runner(...)` in Python and `client.beta.messages.toolRunner(...)` in TypeScript. Decide what belongs at each marked line.

```python
for message in runner:
    tool_response = None
    if message.stop_reason == "tool_use":
        tool_response = runner.generate_tool_call_response()

    if tool_response is not None:
        for block in tool_response["content"]:
            if block["type"] == "tool_result":
                block["cache_control"] = {"type": "ephemeral"}
        # (A)
```

```typescript
for await (const message of runner) {
  const result =
    message.stop_reason === "tool_use" ? await runner.generateToolResponse() : null;

  if (result && typeof result.content !== "string") {
    for (const block of result.content) {
      if (block.type === "tool_result") {
        block.cache_control = { type: "ephemeral" };
      }
    }
    // (B)
  }
}
```

**Answer A.** The Python loop finishes with `runner.append_messages(message, tool_response)`. The call passes both the assistant message and the edited dict, whose shape is `{"role": "user", "content": [...]}`, and it stops the runner from appending the original result.

**Answer B.** Nothing goes there. The TypeScript code has mutated the response in place, and the runner automatically appends the assistant message along with that mutated response, so no `pushMessages` call is required.

Two guards deserve attention. Both loops request a tool response only when the stop reason is `tool_use`, and the TypeScript loop also checks that `content` is not a string before iterating over its blocks.